A developer running a multi-agent control room parses tool text with regular expressions to list agents, infers who each inter-agent message is for, and has no timestamps for queued notifications.

Version 0.3.292 of the TypeScript Claude Agent SDK added structured fields for all three jobs:

- The `ListAgents` tool's `tool_use_result` gained typed `sections` and `notes`, so hosts can list agents without parsing its text.
- SendMessage `tool_use` inputs on assistant messages gained `recipient_kind`, and their top-level `approve` became always a boolean, so hosts no longer infer them from the raw input.
- The `ReadNotifications` tool output gained `read_at`, when the tool read the session's queued notifications, and `arrived_at` on each notification, when it reached the session.

Both time fields are optional, so her code should check for them before showing how long a notification waited.